**Q: Proposal-builder skill, Small Business plugin: what sections does its default proposal have, and in what order?**

Anthropic's proposal-builder skill defines a fallback structure, used when the owner has no template, with ten sections in this order:

1. Header
2. What you asked for
3. What we'll do
4. What's not included
5. Assumptions
6. Investment
7. Timeline
8. Terms
9. Next step
10. Signature block

The customer's need comes first, followed by scope, exclusions and assumptions, so the price (labeled "Investment") appears sixth. The structure is written out in the skill's reference file `proposal_structure.md` in the anthropics/knowledge-work-plugins repository.